# Troubleshooting: no EFS objects in a customer's bucket

**Applies to:** Claude Platform workspaces with Enterprise Frontier Safeguards (EFS) that are linked to one customer and use a bucket that the customer holds on Amazon S3 or Google Cloud Storage.

**Symptom:** You sent requests on the customer's behalf, the requests were accepted, and the customer reports seeing nothing new in their bucket.

**Check 1: which workspace carried the requests?** Acceptance proves little here. A workspace with no link to the customer takes that customer's requests too, and it handles the data with its own key, its own bucket, and its own retention settings. Confirm that the traffic went through the linked workspace.

**Check 2: was the user profile ID sent?** The customer's user profile ID belongs on every request routed through the linked workspace, not just on the first.

**Check 3: has enough time passed?** EFS objects can be slow to appear in either kind of bucket. Ask the customer to look again later.

**Check 4: is the customer looking in the right place?** The customer is the one who inspects the bucket. On Google Cloud Storage, the new objects are found in the customer's own folders.

**Prevention:** Run a test ahead of real traffic. Send test requests that carry the customer's user profile ID through the linked workspace, and have the customer look for the resulting objects. This confirms that the attach took effect and that objects arrive. Move production requests over only after that check passes.